# Decision guide: choosing a credential for the Claude Code GitHub Action

The Claude Code GitHub Action has to authenticate before it can run Claude Code in a workflow. Three questions settle which method to use.

**Do you want to avoid storing any long-lived secret?** Use workload identity federation. The action takes the workflow's GitHub OpenID Connect (OIDC) token and exchanges it for Claude API access through a Claude Console service account. The exchange needs the `id-token: write` permission on the workflow, and supplying your own `github_token` does not remove that requirement.

**Will several repositories share the secret?** Use a Claude Console API key that keeps working after its creator leaves. A service account key scoped to one Console workspace is an example. An OAuth token is a poor fit here, because it is tied to the subscription of whoever ran `claude setup-token`.

**Are you setting up a single repository?** Either repository secret works. `ANTHROPIC_API_KEY` stores a Claude API key from the Claude Console at platform.claude.com. `CLAUDE_CODE_OAUTH_TOKEN` stores an OAuth token that authenticates with a Claude subscription. The token option is available on Pro, Max, Ultra, Team, and Enterprise plans, and you generate the token by running this command locally:

```
claude setup-token
```

Whichever secret you store, the workflow file must pass it to the input that matches its type:

| Credential | Secret name | Workflow input |
| - | - | - |
| Claude API key | `ANTHROPIC_API_KEY` | `anthropic_api_key` |
| Subscription OAuth token | `CLAUDE_CODE_OAUTH_TOKEN` | `claude_code_oauth_token` |